Three weeks sit blocked out on a payroll company's roadmap for "prompt rewrite." The team runs an internal agent on the Claude API that converts old shell scripts into Python jobs, and the lead assumes that moving it from Claude Sonnet 4.6 to Claude Sonnet 5 means starting the instructions from scratch.

That rewrite isn't required. Claude Sonnet 5 performs well out of the box on prompts written for Claude Sonnet 4.6, and coding and agentic tasks, which describe this converter, are particular strengths of the model.

The team can run the existing prompts unchanged on Claude Sonnet 5 and then look at the behaviors that most often need tuning, such as response length and effort level. Request settings still deserve a check: adaptive thinking is on by default on Claude Sonnet 5, so the `max_tokens` output limit should be revisited.